**Q: I heard Microsoft killed Office telemetry. So there's no Office-side record left for troubleshooting add-ins like Claude for M365, correct?**

That is only half right. Microsoft no longer supports the Office Telemetry Dashboard, but it keeps the Office Telemetry Log. The log is still a record you can check on Windows when you investigate a crash or hang with Claude for M365, and it can list add-in CPU and runtime error events.

It stays off until an admin turns on the `EnableLogging` policy, and it records events only from then on. After you enable the policy, open:

```text
%LOCALAPPDATA%\Microsoft\Office\16.0\Telemetry
```